**Three hundred pages on pianos for a question about one sticky key**

A piano technicians' app sends its full body of tuning, regulation, and repair material with every request to `claude-sonnet-4-6`. Most questions touch a tiny part of it, yet the context window is crowded before the conversation starts.

Agent Skills avoid this through progressive disclosure, which means that information loads in stages as needed instead of consuming context upfront. A Skill is a directory on a filesystem and can contain three types of content, each loaded at a different time:

* **Level 1, metadata:** the `name` and `description`, always loaded.
* **Level 2, instructions:** the `SKILL.md` body, loaded when the Skill is triggered.
* **Level 3, resources and code:** bundled files, loaded as needed.

Repackaged as a Skill, the piano material puts only Level 1 in context at startup, and `claude-sonnet-4-6` reads the rest when a request calls for it.